Getting a developer's email address to the Claude apps gateway takes a different step in each identity provider. PingFederate needs an enabled OpenID Connect Policy that emits `email`. Entra needs `email` as an optional claim on the app registration. Okta needs it among the ID-token claims of a custom authorization server. The Okta org authorization server, like any provider that offers `email` only at its userinfo endpoint, needs `oidc.userinfo_fallback: true` in the gateway's configuration instead. These steps clear the logged rejection `id_token missing email claim`.